**I assumed Claude's code execution sandbox would keep my files for the follow-up request, but they were gone. How do I stay in the same environment?**

Each Claude API request starts in a new container unless you ask for an earlier one. When Claude runs code with the code execution tool, the response has a top-level `container` object holding two values: the container's `id` and an `expires_at` timestamp. Save the `id` and send it in the top-level `container` parameter of your next request to continue in that container. Once a container has expired, referencing it produces an error, and you resend the request without `container` to get a new one.